# Formal Review or Pre-Review? Choosing a Request for an MCP Proposal

Proposals for the Model Context Protocol (MCP) specification, called SEPs, reach the Core Maintainers through the SEP review queue at https://voting.modelcontextprotocol.io/p/seps. A working group lead or a Core Maintainer makes the submission, which can happen at any time of year. Each entry asks for one of two things: a formal review or a pre-review.

## Choose pre-review when the proposal is unfinished

A pre-review is a discussion of a proposal's direction, dependencies and major concerns before the proposal is complete. A working group lead or Core Maintainer can request one. The entry requirements are light:

- The link can point to an early proposal anywhere, such as a working group repository or an extension repository.
- No SEP number is needed yet.
- The sponsoring group's approval is not needed yet.

The outcome is feedback for the authors. A pre-review neither approves the proposal nor holds a place for it in a release.

## Choose formal review when the SEP pull request is ready

A formal review entry must link to the SEP pull request in the MCP specification repository, github.com/modelcontextprotocol/modelcontextprotocol. Extensions Track SEPs are no exception: they are proposed in the specification repository, not in an extension repository.

## Two quick cases

An early extension draft that lives in an extension repository and has no SEP number fits a pre-review. The same idea, once it needs formal review, has to be a SEP pull request in the specification repository.

Under either choice, being in the queue does not guarantee review time or inclusion in an MCP release.